Anneliese maintains a parser for a university lab's agent tooling. When she reads what is attached to a session's sandbox, she wants to handle every kind of attachment the API can send back.

In the beta Claude Managed Agents API for Amazon Bedrock, such an attachment is a resource, and in API responses it has the type `BetaManagedAgentsBedrockSessionResource`. It is one of four types:

```
BetaManagedAgentsBedrockMemoryStoreResource
BetaManagedAgentsS3MountResource
BetaManagedAgentsS3ObjectResource
BetaManagedAgentsSandboxPathResource
```

They cover a memory store, an S3 mount, an S3 object and a sandbox path. Only the memory store type has `Bedrock` in its name. Anneliese writes four branches and feeds them from `GET /anthropic/v1/sessions/{session_id}`, because the list of sessions shows only the memory stores among a session's resources.